Claude Fable 5.1 cannot read the thinking blocks, the stored reasoning, that Claude Fable 5.2 produces. Compatibility between the two on the Claude API is therefore one-way. Moving a conversation forward from Claude Fable 5.1 to Claude Fable 5.2 preserves the reasoning so far. Moving it back removes whatever reasoning Claude Fable 5.2 contributed, and no error is returned to flag the loss.